**Q: I'm new to Zoom's Contact Center SDK and writing my first iOS integration. Can I start working with a channel straight away and fill in the context afterwards?**

Not according to the Zoom plugin's `contact-center/ios` skill. The skill, published in Anthropic's `anthropics/knowledge-work-plugins` repository, keeps a list of rules it calls "Hard Guardrails", and the first reads: "Set `ZoomCCContext` before channel operations." `ZoomCCContext` is the context type of the Zoom Contact Center SDK for iOS, so the context comes first and channel work follows.

Another guardrail in that list covers how channels are set up: "Use item-based initialization for channels." In this SDK, the skill identifies `ZoomCCItem` as the type that represents items.